A greenhouse-monitoring agent reads leaf photos through an MCP tool and has a custom diagnosis tool that calls Claude separately. Its owner asks what still works once a backup model handles a declined turn.

Under server-side fallback (beta on the Claude API, header `server-side-fallback-2026-07-01`), the request's server tools, MCP connector and advisor tool all carry over, and the fallback model can call them. Images from MCP tools are the gap. They are left out after a fallback model takes over, and no error signals it, so an answer from the backup may have been written without the leaf photos.

The diagnosis tool is a separate matter. The `fallbacks` field covers one request and doesn't extend to model calls that the developer's tools make. The tool's own call needs its own `fallbacks` field and beta header.